**Explicit null for `budget` in Python, TypeScript, Ruby, C# and the CLI**

`budget` set to an explicit null removes the cost cap from a Claude Managed Agents (beta) session. Each language writes that null in its own way:

| Where | Form |
| --- | --- |
| Python | `budget=None` |
| TypeScript | `budget: null` |
| Ruby | `budget: nil` |
| C# | `Budget = null` |
| CLI | `--budget null` |

The removal is one-way: afterward the session no longer accepts a non-null budget. Work that had paused at the cap resumes automatically.